# Glossary: who stands behind a tool in Inference hooks

Inference hooks let a Claude Enterprise organization run an AI security server, an HTTPS service that Anthropic calls for an allow or deny verdict. The terms below appear in the tool call frame, the request that lists the tool calls Claude has produced.

**`tool_info`.** An object on each `tool_use` block of a tool call frame. It identifies the party that runs or provides the tool. It is silent on what the tool can reach.

**`"platform"`.** A `tool_info.type` for a tool that the Claude API executes in the course of serving the request.

**`"application"`.** A `tool_info.type` for a tool that Anthropic also runs, but as part of the application the request came from.

**`"third_party"`.** A `tool_info.type` for a tool hosted on a server Anthropic knows of, for instance a connector or an MCP server. Knowing of a server is different from vetting it, and the value makes no claim that Anthropic has vetted it.

**`"client"`.** The `tool_info.type` for everything else. Usually the application that calls Claude runs such a tool.

**`origin`.** On some third-party tools, the scheme, host and non-default port of the server's URL, such as `https://mcp.crm.example.com`. Private and local addresses can appear, `localhost` among them. When the field is missing, the address is unknown, which is no evidence of safety.

**`verified_origin`.** A field that accompanies `origin` wherever `origin` appears. It is `true` only when Anthropic makes the connection to the server itself. A `false` value says nothing more than that Anthropic hasn't confirmed the origin. Since a different tool can carry the same name and the same `type`, neither one justifies an allow by itself. The server's address is confirmed only by an `origin` whose `verified_origin` is `true`.